How can a team tell that a cheaper Claude API configuration still does the job? The dollar figure alone cannot answer, since a regression and a saving look alike when nothing measures the results. Some check on the project's LLM calls has to exist, whether that is an eval, a test suite or a set of outcome checks. In the `/claude-api cost-optimize` workflow this check is the quality bar, and its absence is flagged prominently in the report.